Product blurbs for a used-furniture marketplace go straight into listings, so a lead-in like "Here is your description" looks like a bug. The developer once suppressed it by writing the reply's first words himself, a prefill that Claude 4.6 and later models and Claude Mythos Preview refuse with a 400 error when it is the last assistant turn.

With Claude Sonnet 5.6 on the Claude API, a direct system prompt instruction replaces it:

```text
Respond directly without preamble. Do not start with phrases like 'Here is...', 'Based on...', etc.
```

Another route is to direct Claude to put its output within XML tags, for example `<blurb>` tags, and publish what is inside them. An occasional preamble can still slip through, and the marketplace code can strip it in post-processing before the listing is saved.